Priya timed her real estate listings chatbot and got a puzzling result. The opening question, which had to process the whole listings file, finished faster than the follow-ups that reused it.

This can happen with prompt caching in the Claude API. The first request with `cache_control` writes the cache and later ones read it, but caching does not affect generation time. A fully cached request can therefore take longer overall when its answer is longer.

The Claude Cookbook's multi-turn example (August 14, 2024, `claude-sonnet-4-5`) recorded this pattern. Turn 1 had no cache read, produced 22 output tokens and took 5.79 seconds. Cached turns 2 to 4 produced 247, 293 and 300 output tokens and took 8.29, 10.14 and 9.53 seconds.

Priya should log `usage.output_tokens` and `usage.cache_read_input_tokens` beside each timing, and compare requests whose answers have similar lengths.